Priya owns her agency's Claude organization, and several Slack channels there include outside freelancers who joined as Slack guests. She wants to decide how the AI behaves around those people without changing how it works in staff-only channels.

Claude Tag, the Slack integration in beta on Team and Enterprise plans where people tag @Claude to hand it work, has a separate control for this. Channels that include Slack guests carry an **Allow Claude to respond to guests** setting. It decides two things: whether Claude responds in the channel at all, and what access Claude has when it does. Priya picks one of three options. **Restrict** is the default and blocks Claude from those channels. **Channel only** lets Claude reply with channel-only access while a guest is present. **Allow** lets Claude reply with its full configured access. As an Owner she can set up this access, which the Admin role cannot do.